Projects in Claude Desktop on 3P (Claude Desktop on a third-party provider) live on each user's computer and aren't shared with other users. For organizations coming from Claude Enterprise, Anthropic recommends two replacements for shared projects. Shared instructions and reference material should be packaged as a skill or plugin and distributed to everyone. Shared files should stay in the file sharing or repository tools the organization already uses.